**Q: I'm pulling rep action rows from Common Room and need to limit them to certain kinds of activity. What values can I put in that filter?**

The filter is `filters.repMetrics` on the `commonroom_query_analytics` tool. The Common Room roi-attribution skill lists five values for it:

- `contactsResearched`
- `recordsActioned`
- `recordsAddedToSep`
- `tasksMarkedDone`
- `tasksDisqualified`

The filter goes with the call shape for action counts and rows, which uses `metrics: ["actions"]` or `["records"]`. Per-rep count calls, such as `metrics: ["recordsAddedToSep"]`, take no `repMetrics` filter.